A public library's catalog MCP server has a list of scope names, and the librarian-developer needs tokens for agents in self-hosted Claude Managed Agents that carry those names and are addressed to the catalog server.

In the Keycloak realm that accepts the deployment's workload authorization grants, each MCP server scope becomes a client scope with the same name. On its **Settings** tab, he turns on **Include in token scope**. On **Mappers**, he adds an **Audience** mapper and enters the MCP server's URL in **Included Custom Audience**. The scope's realm role is assigned on the **Scope** tab.

Next, he adds the client scope to the deployment's client as optional. These steps are done for every scope the catalog server has today and again whenever a new one appears.